**Q: Now that Claude models like Claude Opus 5.5 accept system messages in the `messages` array, can I drop the `system` parameter and make my opening prompt the first message? I'd like to include an image in it too.**

Neither part works. A `role: "system"` entry in the Claude API's `messages` array is a mid-conversation system message, intended for operator instructions that show up later in the exchange. It cannot be `messages[0]`. Your initial prompt still belongs in the top-level `system` parameter:

```json
"system": [{"type": "text", "text": "<stable core>", "cache_control": {"type": "ephemeral"}}]
```

The `cache_control` marker shown there is the prompt caching breakpoint. As for the image, a mid-conversation system message accepts text content only.